Two developers at a medical billing company authenticate Claude Code with keys instead of their work login, and their manager asks whether either may handle protected health information (PHI) that way.

The answer depends on the Claude Console organization behind each key. The company's Claude Enterprise organization has the HIPAA configuration applied, a setting that puts local Claude Code and Cowork under its Business Associate Agreement (BAA) with Anthropic. Claude Code with a Claude Console API key is available, but such sessions run without that configuration.

If the Console organization has zero data retention (ZDR) enabled, the sessions are covered under the BAA through ZDR, not through the HIPAA configuration. If it doesn't have ZDR enabled, they are not covered and PHI stays out. The manager should check the ZDR status of the Console organization for each key.